The week-over-week check is a calculation the caller performs on daily cost rows from the Usage and Cost Analytics API to surface Claude Enterprise members whose spend has jumped. Rows are first collected by `group.actor.user_id`. Two sums follow for each member: one over the most recent 7 days and one over the 7 days prior. A member is flagged when the recent sum exceeds the prior sum by a multiple that the organization picks, with three as one example. An admin then either adjusts that member's cap through `POST /v1/organizations/spend_limits` or gets in touch with them.